A platform engineer named Kwame set up Claude Code for his team through Amazon Bedrock. A colleague at another company showed him an interactive deploy-failure dashboard that Claude Code had published to a link, and Kwame can't reproduce it. He considers moving to another cloud to get it working.

Switching clouds wouldn't help. The dashboard is a Claude Code artifact, a live web page published from a session to claude.ai, and artifacts require the Anthropic API as the model provider. They are not available on Amazon Bedrock, Google Cloud's Agent Platform, or Microsoft Foundry. On those providers, Claude writes a local HTML file or says it cannot publish.

To publish, Kwame needs a session that uses the Anthropic API and is backed by a claude.ai account, signed in with `/login`, on a Pro, Max, Ultra, Team, or Enterprise plan.